A data engineer at a retailer wrote two cleanup rules for her dashboard: one strips a leading tag from packaged skills' names, and one renames the catch-all row to something executives can read.

Both rules duplicate what the Claude API already does in the `skill_display_name` field of Get Skill Usage, `GET /v1/organizations/analytics/skills`. This field holds a human-readable name for rows whose `skill_name` is an opaque id. Plugin skill names appear in it without their 'plugin:' prefix, and the literal 'unknown' bucket row gets the fixed label 'Unknown skill'.

She can read `skill_display_name` directly and drop both rules, keeping a fallback to `skill_name`, since the display name can be null, for example when display-name resolution is not enabled for the organization. Calling the endpoint takes a Claude Enterprise plan and an API key with the `read:analytics` scope.